**Reaching a database versus knowing a checklist**

Kwame, an analyst who writes internal tools, wants two things from Claude Code: to query his team's database directly instead of working from pasted results, and to follow the team's code review checklist.

The first is a job for MCP, a protocol for connecting Claude to external services. MCP gives Claude purpose-built tools and data access for an outside system, as in Slack integration, database queries or browser control. The MCP server handles the connection and authentication.

The second is a job for a skill. Skills provide knowledge, workflows and reference material, such as a code review checklist, a deploy workflow or an API style guide.

Kwame connects the database as an MCP server, which gives Claude tools to run queries. He saves the checklist as a skill, a markdown file that Claude loads on demand.